**An organization admin wants to list tunnels: which secret goes in the request?**

Holding an Admin API key does not help here, because no MCP tunnels endpoint on Claude Platform accepts one. The caller first performs an exchange through Workload Identity Federation (WIF) and receives an access token. The scope needed on it is `workspace:manage_tunnels`. The exchanged value then fills the placeholder in `Authorization: Bearer <token>` on each request to `/v1/tunnels`. MCP tunnels on Claude Platform are a research preview, and this credential does not describe tunnels in Claude Enterprise, which have credentials of their own.